**Worried about a surprise reservation**

An office coordinator named Yuki is exploring hotel options for a team offsite that her manager hasn't approved yet. Booking.com is linked to her Claude account, and she hesitates to discuss dates in case Claude reserves rooms while she is still just comparing.

She can explore freely. Claude doesn't transact on its own through connected apps, the outside apps a person links so that Claude can access them on their behalf. Before Claude books, buys, or reserves anything for Yuki, it checks with her first. For any connected app with a booking or purchase flow, she confirms the details before anything is finalized. So she can talk through the trip with Claude now and give her confirmation only once the offsite is approved. The same rule covers a grocery cart that Claude starts building in Instacart.